Switching a PDF from a URL source to base64 data, or to a Files API `file_id`, is the fix for one specific failure on the Claude API. That failure arises in organizations whose admin has disabled PDFs by URL through the Claude Console. A developer can recognize it by the error code on the failed request, which reads `organization_media_urls_disabled`.